# Style guide for authors: manifests, skills, commands and agents

Follow these conventions when your plugin will be published to Claude Enterprise through the Plugins API. They come from the upload rules that apply to creating a plugin and to creating a new version of one.

## The manifest

Ship exactly one manifest, at `.claude-plugin/plugin.json`, and declare a `name` in it.

```json
{
  "name": "sales-briefs-2",
  "displayName": "Sales Briefs",
  "description": "Drafts account briefs before customer calls."
}
```

Write `name` with lowercase letters, digits, and hyphens, in 64 characters or fewer. The letters may come from any alphabet. Uppercase letters, spaces, underscores, and other punctuation are rejected. `displayName` has a cap of 64 characters and `description` a cap of 500.

## Skills

Start every `SKILL.md` with valid YAML frontmatter that sets `name` and `description`. This covers skills in `skills/` and skills in any path the manifest lists under `skills`. Keep XML tags such as `<example>` out of both values.

```yaml
---
name: account-brief
description: Summarizes an account before a call.
---
```

## Unique names

Give each skill a name no other skill has, and do the same among commands and among agents. Placing a command or agent in a subfolder of `commands/` or `agents/` adds the subfolder to its name, except when the manifest names that file or subfolder directly.

## When the server refuses

A broken rule normally produces a `400` with no `error_code`, and no plugin or version is stored. Read `message`, but recheck the whole plugin, since it might not list every problem. A request body above 200 MB gets `413` with the error type `request_too_large`. The server runs further checks, so meeting every published rule does not guarantee acceptance.